**Questions and Answers: The Selling Side of AfterShip Channels for TikTok Shop**

*What is it, and where is it found?*
AfterShip Channels for TikTok Shop is a plugin listed in the Claude marketplace under the tagline "List, sync & grow your TikTok Shop business". Its listing states that it brings both multi-channel commerce (selling across several channels) and affiliate operations into Claude.

*Which products can be published to a TikTok Shop?*
The listing names two kinds: Amazon products and DTC products, meaning direct-to-consumer ones.

*What stays in sync?*
Three things do, according to the listing: inventory, orders and fulfillment.

*Can a seller see how a shop is doing?*
The listing says that sellers can track how each TikTok Shop is performing, and one of the plugin's tools is named `get-tiktok-shop-performance`.

*Which tools cover stores, products and orders?*
Besides the performance tool, there are eight. The category and store tools are `get-ecommerce-categories`, `get-ecommerce-stores` and `get-sales-channel-stores`. For products and listings, the plugin has `get-products` and `get-product-listings`, along with `smart-list-products` and `get-smart-list-result`. The order tool is `get-orders`.

*How much of the plugin do these tools represent?*
These nine are part of a total of 24 listed tools. The remaining fifteen cover account checks, affiliate setup, creators, samples and outreach.